Per-case result writing means that an eval runner for a Claude app saves each result row as soon as its case completes. A case is one test input run through the app and graded. The runner does not hold rows in memory for one batch write at the end, so a crash in the middle of a run leaves the finished cases safely on disk.